At a small architecture practice, Daniel handles IT part-time. He writes a script to modify one of the firm's stored logins through the Claude API, but the change is refused. He needs to know where that login can actually be edited.

The response shows HTTP status 400 and the error code `credential_read_only`. The Claude API beta reference describes it this way: "The credential is read-only: it is changed in claude.ai." The API declines his modification because this credential is read-only, and claude.ai is the place where it is changed. Daniel should make the change there instead of through his script.

If he wants the script to report the case clearly, it can test for `error_code` equal to `"credential_read_only"`. The `details` field is a `BetaCredentialReadOnlyErrorDetails` object carrying that same code.